Hobbyists on a trading-card pricing site can paste in their own valuation formulas as code, which an agent runs for them. All of their sessions currently sit in a single self-hosted environment on Claude Managed Agents (beta). How far would one stolen worker credential reach?

The environment service key, `ANTHROPIC_ENVIRONMENT_KEY`, is scoped to one environment's work queue, so in this shared setup it reaches every hobbyist's session. When a sandbox runs untrusted code, consider provisioning a separate workspace and environment for each trust boundary, such as each user. Each key then reaches only that boundary's sessions.

Cloud platforms differ, because workers there authenticate with the platform's credentials. On Claude Models on Google Cloud (Anthropic managed), the worker's IAM role covers every workspace in the project, so each untrusted workload needs a separate project.